**A full temp disk blocks a sandboxed command in Claude Code**

If the temp disk has no room left, the Claude Code sandbox can fail to create a folder that it must shield from a command. Recovery takes two steps in order: first clear space on the temp disk or repair the disk, and then tell Claude to rerun the command. The error that calls for these steps reads `The sandbox could not create <dir>, a folder it must protect from the command, because the temp disk is full`.